Two teammates install the same fixed version of an assistant tool a month apart. Ravi, their platform engineer, compares the laptops and finds different underlying libraries.

The tool is a local Model Context Protocol (MCP) server started with `npx`, and the mismatch comes from what a pin covers. Pinning a package version with a launcher such as `npx` or `uvx` fixes only the top-level package. Its transitive dependencies, the packages that it pulls in indirectly, are typically resolved fresh at install time, and that is exactly where a compromised dependency arrives.

To freeze the entire dependency tree, Ravi runs the server from a container image pinned by digest, a reference of this form:

```
image@sha256:...
```

The stdio transport works unchanged with a container, because the client talks to its stdin and stdout. Ravi still has to update the pin deliberately when a security advisory appears.